An integration that requests call history detail from Zoom Phone by `callHistoryId` has a migration target listed in the partner-built Zoom plugin for Claude. According to the API migration map in the plugin's phone skill, requests to `GET /phone/call_history_detail/{callHistoryId}` move to an endpoint whose path parameter is `call_element_id`. The new endpoint is `GET /phone/call_element/{call_element_id}`.